An outdoor-event planner lets Claude search the web and also call the developer's own `get_weather` function. He expected each tool to cost one extra round trip, but the timeline shows only two requests in total.

OpenTelemetry traces of the Messages tool runner, the Anthropic SDK helper that executes your tools and sends back their results, show why. Web search is a server tool, so the Claude API runs it inside a single request. Within the first `anthropic.messages.create` server span (a span is one step of a trace), `anthropic.tool_use web_search` sits between two `anthropic.model_request` spans.

A custom tool works differently. When the model asks for `get_weather`, that request ends. The tool runner executes the function, recorded as `anthropic.custom_tool_use get_weather`, then sends the result in a second `anthropic.messages.create` request. The custom tool's span requires SDK tracing.